`tools`, `mcp_servers` and skills of the session agent pass to any agent that a workflow defines in a Claude Managed Agents (beta) dynamic workflow run. A workflow is the plan that the session agent writes when it starts a run, and it can define its own agents for the run's threads. Today such an agent receives all of these, though the API doesn't promise the full set. The tools it receives keep their permission policies.